**Q: A colleague ran `/claude-api customer-zdr-eligibility` fine, but it isn't available for me. What would cause that?**

Four conditions are worth checking. This subcommand of the `claude-api` skill requires the latest version of Claude Code, and it isn't available in any of these setups:

- Claude Code is running through a cloud platform
- Claude Code is running through a Claude apps gateway
- telemetry is turned off

An outdated install or any one of those three would explain the difference. Where it is available, the subcommand helps you write code that checks which of your end customers are eligible for zero data retention, abbreviated ZDR.